Aviary is FutureHouse's open-source framework and environment for AI agents. It coordinates the agents' interaction with scientific tools and manages complex research workflows. The name follows FutureHouse's bird-themed naming convention, which was inspired by the way birds are endowed with natural intelligence that is amplified by their ability to use tools, much like FutureHouse's agents.